**Glossary: four terms for exporting the Compliance API Activity Feed**

**At-least-once.** The delivery model that clients of the Claude Compliance API should assume for the Activity Feed, the list of administrative and resource events at `/v1/compliance/activities`. Every activity arrives one or more times. Repeats come from retries: when a run fails partway and the client tries again, the feed can hand back activities that are already in storage. The remedy is to compare the `id` field of each incoming activity with the stored ones and drop the matches.

**Correctly paginated traversal.** The condition attached to that guarantee. Pagination splits the feed into pages of up to 5,000 records, and a cursor-driven client must keep requesting pages until `has_more` is `false`. The promise that each activity appears at least once applies to a traversal done properly. A client that stops while `has_more` is still `true` has left pages unread.

**Completeness log.** The client's own evidence that an export run finished. The list endpoints of the Compliance API send back no `total_count` field and no checksum, so a response holds nothing to compare a record count against. For each run, the client writes down the starting cursor, the terminal `last_id`, how many records it exported, when the run happened, and the `request-id` of the final page.

**Provenance metadata.** The information kept beside exported records to maintain chain of custody, meaning a documented account of where each record came from. It has four parts: the source endpoint, the query parameters, the run timestamp, and a content hash of each record. The run timestamp is the only value that appears both here and in the completeness log.